Most pull requests at Olu's ticketing company touch page layouts and wording. He wants Claude's review to run only when login code, API code or a security settings file changes. With Claude Code Action, a Claude Code action for GitHub pull requests and issues, the workflow adds a `paths:` filter under the `pull_request` trigger, so it fires only for changes to those files. The solutions guide, `docs/solutions.md` in anthropics/claude-code-action, shows:

```yaml
on:
  pull_request:
    types: [opened, synchronize]
    paths:
      - "src/auth/**"
      - "src/api/**"
      - "config/security.yml"
```

The three paths are samples, so Olu substitutes the locations of his own critical files. The guide calls this pattern useful for compliance or security reviews, and its expected output is a security-focused review when critical files are modified.